An outstanding balance on a Claude Console organization blocks its deletion until the balance is paid. During the deletion flow, the Console Admin sees a message prompting them to pay the balance first. That prompt routes the Admin to the Billing page at platform.claude.com/settings/billing. The deletion process can move forward only after payment.